An admin who wants Claude in Claude Tag to work with GitHub does not manage that access through a credential. Other code hosting follows the usual pattern, since GitLab has a connection guide that covers a credential and an **Allowed websites** value. Access to GitHub is instead managed through the Claude GitHub App, and the page titled Configure GitHub access describes how to set it up.